# Ambral and Vulcan Technologies compared

Anthropic's article of November 17, 2025 profiled both Y Combinator startups as users of Claude Code, its agentic coding tool. They began from different technical positions and work on different problems.

| | Ambral (W25) | Vulcan Technologies (S25) |
|---|---|---|
| Field | AI-powered account management | Regulatory code complexity |
| Founders | Jack Stettner and Sam Brickman | Tanner Jones (CEO) and Aleksander Mekhanik, April 2025 |
| CTO | Stettner, also the sole engineer | Christopher Minge, hired after the first prototype |

**Engineering background.** Ambral had an engineer among its founders. Vulcan started without a traditionally trained one: Mekhanik's college studies were in ML and mathematics, and the last programming Jones had done was pen-and-paper code in an AP JavaScript class in high school. Minge brought experience from Google, where he had worked on Gemini and Waymo.

**What Claude Code changed.** At Vulcan the reported effect was speed: once Claude Code launched, the article says, the velocity of the three-person team multiplied again. At Ambral it also shaped the architecture. Stettner said Claude Code's subagents helped his development so well that he wanted the same sub-agents inside the product's research engine.

**What the product does.** Ambral's core research engine runs on the Claude Agent SDK, with one dedicated, expert Claude sub-agent per data type. User chat and customer automations both rest on these sub-agents, which retrieve and reason over Slack messages, meeting transcripts, usage data and product interactions. Vulcan's product is AI-powered regulatory analysis. According to the article, it identified redundant and duplicative requirements in Virginia and so helped reduce the average new-home price there by $24,000, saving Virginians over a billion dollars a year.